An archived environment, an archived agent reference and a rate limit on session creation call for different fixes, so alerting code needs to tell them apart. Claude Managed Agents (beta) labels them `environment_archived_error`, `agent_archived_error` and `session_rate_limited_error`, among other possible types. When a scheduled deployment fails to start a session, the label appears as `type` inside the `error` object of the failed deployment run, accompanied by a `message`.